Three people at a solar installation company are each waiting for someone else: the Salesforce admin, the owner of the Claude organization, and a sales rep eager to see her pipeline in Claude. Nobody is sure who moves first.

Setup for Salesforce in Claude, the plugin that brings Salesforce data and workflows into Claude, follows three steps in order. First, the Salesforce admin requests access through AgentExchange and completes the setup instructions in the acceptance email. Second, a Claude admin with Primary Owner or Owner access enables the plugin by choosing an installation preference and connecting the Salesforce MCP connector. Third, members such as the rep turn on the plugin and use it, which is possible only once the first two steps are done. The plugin is in beta on all paid Claude plans for organizations Salesforce approves.